The desktop extension allowlist in Claude Desktop limits installation once an Owner or Primary Owner of a Team or Enterprise plan enables it. Users can't install new desktop extensions that aren't on the allowlist. They can download extensions only from the sanctioned in-app registry, and they can no longer drag or click to install MCPBs (MCP Bundles, .mcpb files). The allowlist does not guard against individuals tampering with local MCP file contents after installation.